# Code review: a Claude Code hook that writes to the terminal

A teammate on macOS submitted this script as a command hook, meaning a shell command that Claude Code runs when an event fires. It is supposed to tell the user that a check ran and ring the bell.

```bash
#!/bin/bash
input=$(cat)
echo "Style check finished" > /dev/tty
printf '\a' > /dev/tty
```

**`input=$(cat)`: approved.** Command hooks get their JSON data on stdin, so reading stdin is correct. Their results go back through exit codes, stdout, and stderr.

**The two `/dev/tty` lines: changes requested.** On macOS and Linux, Claude Code starts command hooks in their own session with no controlling terminal. The hook process can't open `/dev/tty`, and it can't send escape sequences straight to the Claude Code interface. Moving these lines into a helper script won't help, because child processes have the same restriction.

Each line has a replacement among the fields a hook can return:

* **The text message** belongs in `systemMessage`, the field for showing the user a message. Some events discard that field or deliver it elsewhere, so check how the event this hook is attached to handles it.
* **The bell** belongs in `terminalSequence`. The same field covers triggering a desktop notification and setting a window title.

**If this becomes an HTTP hook.** The author mentioned porting the check to a web service. An HTTP hook receives the same JSON, delivered as the POST request body in place of stdin. It communicates its result through the HTTP response body, where a command hook would use exit codes, stdout, and stderr.